**When Claude Code starts a subagent, can it already know what I've been discussing, or do I have to explain everything again?**

It can already know, if the subagent is forked. In Claude Code, a forked subagent is one started through the Agent tool with this input:

```
subagent_type: "fork"
```

A fork inherits the full conversation and also that conversation's prompt cache. A subagent that begins from a blank context has none of your earlier discussion, whereas a fork begins with everything you and Claude Code have covered so far. If you've spent a long session working through a codebase and settling decisions, a forked subagent starts out already holding that background.